Someone returning from time away needs to find out what happened while they were gone. A person beginning the workday may want a list of where they were mentioned and what they have been asked to do, and at the end of a week they may want its decisions and document updates laid out by project. These three needs are the stated use cases for the digest skill of the Enterprise Search plugin, published in Anthropic's anthropics/knowledge-work-plugins repository.